A clinical scientist moving from a conventional drug program to a biologic asks her team what changes in the evidence package. The clinical-trial-protocol skill, from Anthropic's anthropics/healthcare GitHub repository, answers in its BLA (Biologics License Application) track.

According to the skill, the clinical data required is similar to an NDA (New Drug Application), for which it cites typically 2 adequate and well-controlled Phase 3 trials. Four points are listed for biologics. Potency assays are critical. Immunogenicity is monitored throughout development. Manufacturing consistency has to be demonstrated. Post-market safety studies (REMS) may be required, which the skill words as a possibility rather than a certainty. To see how earlier products handled immunogenicity and manufacturing, the skill has Claude consult the Purple Book and CBER guidance. None of this is medical, legal or regulatory advice.